On Monday, Adaeze gave her recipe assistant's container of memories a tidier title. On Tuesday, freshly started sessions could not find their notes, because her system prompt still told the agent to look in a folder path built from the old title.

This follows from how a memory store, a named container for agent memories, works in Claude Managed Agents on Amazon Bedrock. The store's name is used for its directory under `/mnt/memory/`. When the `name` parameter of the beta Update a Memory Store endpoint changes that name, sessions created after the change use the new name for the directory.

```
POST /anthropic/v1/memory_stores/{memory_store_id}

{"name": "Kitchen Notes"}
```

Adaeze revises the path in her prompt so that it matches the directory under `/mnt/memory/` that new sessions now use for the renamed store.